**`anthropic/maxResultSizeChars` and large background MCP results**

`anthropic/maxResultSizeChars` lets an MCP tool raise the size limit that Claude Code applies to results of background MCP tools. Claude Code 2.1.346 (December 11, 2026) changed the handling of those results: one that is over 50,000 characters is saved to a file, which uses less context. A tool that needs a higher threshold than 50,000 characters raises it with this value.